The recommendation template in Step 6 of the initiating-coverage skill's Task 3 workflow (anthropics/financial-services) lists key investment catalysts, each with its timing and supporting points. It then lists key risks to the price target, split into downside and upside risks. Every risk is tagged with a probability (low, medium or high) and an estimated percentage impact, as in these made-up entries:

```
1. Competitive Pressure (High probability, -15% impact)
1. M&A Bid (Low probability, +35% impact)
```